**Replacing a webhook secret from the browser**

An administrator who prefers not to call the Admin API can create an endpoint or replace its signing secret in the Claude Console. This works for organization webhook endpoints (Claude API, beta) that handle encryption key events or customer-owned storage events, and only with the `admin` organization role. After either action the secret appears a single time, so save it then. Go to platform.claude.com/settings/webhooks and open the **Organization** tab of that Webhooks page.